A ferry company lets Claude check sailing times through a tool server that the company wrote. The server starts a fresh trace for every lookup, so a slow answer appears in the monitoring dashboard as two unrelated records, one from Claude and one from the server.

OpenTelemetry tracing with the Claude API supplies the link between them. A span is the record of one operation, and the API passes W3C trace context to MCP (Model Context Protocol) servers. The server reads the `traceparent` in `params._meta` of incoming requests such as `tools/call` and puts its own spans under it. In a `tools/call` request, the value references the MCP client span.

The value arrives under either of two conditions: the ferry app's request to Claude has a `traceparent` header, or a destination (the OTLP endpoint and credentials that the organization added for span export) receives that request's spans.